Skill scanning, the check for malicious skills and plugins in Claude Desktop on third-party (3P), runs on every new version that a user saves once an administrator has turned it on. A scan starts when a user creates, uploads, or edits a skill or a plugin in the app, and also when the user has Claude save one. The new version is unavailable until its scan finishes, and the app blocks any version that fails.